Adspirer Marketing Analytics, a read-only analytics plugin made by Adspirer, appears in the Claude marketplace under three categories: Marketing, APIs and Websites. Its developer tier is "Verified". The marketplace explains that tier by saying that Verified plugins come from developers whose identity Anthropic has verified, so the label concerns the identity of the developer behind the plugin.